**Which ID goes where in a Managed Agents resource update**

Two identifiers are involved when Java code updates a resource, such as a mounted GitHub repository, on a Claude Managed Agents session. The resource's own ID leads the argument list of the beta call `client.beta().sessions().resources().update(...)`. The ID of the session that owns the resource is placed in the second argument, using the builder method `.sessionId(session.id())`. That second argument is a `ResourceUpdateParams`, imported as `com.anthropic.models.beta.sessions.resources.ResourceUpdateParams`.